**Changing an outbound campaign's status in Zoom Contact Center**

Status changes for an outbound campaign have their own endpoint in the Zoom Contact Center API, separate from the general update operation `updateOutboundCampaign` at `/contact_center/outbound_campaign/campaigns/{campaignId}`. The dedicated call is PATCH `/contact_center/outbound_campaign/campaigns/{campaignId}/status`. In the endpoint inventory of the Zoom plugin's rest-api skill (anthropics/knowledge-work-plugins), its operation ID is written as one word with only the first letter capitalized: `Updateanoutboundcampaignstatus`.